**Q: I've got a shortlist of four ETFs. I assume the comparison skill in Claude's Morningstar plugin can line all four up side by side in one go?**

That assumption is mistaken. The `fund-comparison` skill in the Morningstar plugin for Claude compares exactly 2 funds or ETFs (exchange-traded funds), so a single comparison covers one pair from your shortlist. The skill uses what its marketplace listing calls a structural-first Morningstar analysis. It starts by producing a structural snapshot in Markdown. After that snapshot, it supports targeted follow-up analysis, and it can also generate self-contained HTML output.